**Q: Reviewing the claude-tag-wif-gateway-sample. I believe our backend services never see the Claude Tag token when the gateway proxies a call. True?**

True. The sample gateway proxies requests that arrive at `/services/{name}/...` to the mapped downstream service, and it never forwards the Claude Tag identity token downstream. In its place the gateway injects a downstream credential, which it takes from an environment variable. With Docker, such a variable is passed on the `docker run` line, as in the README's `-e EXAMPLE_API_TOKEN=...`. The proxy route, written `/services/{name}/{path}`, is implemented in `gateway/main.py`.